While updating an architecture diagram, Sofia, a solutions architect at a furniture retailer, wants to label the region where her product-question agent runs inference. The `anthropic_beta_agent` data source in the Anthropic Terraform provider (public beta) reads a Claude Managed Agents agent and exposes `model.inference_geo`, a read-only String naming the geographic region for model inference.

```hcl
data "anthropic_beta_agent" "products" {
  agent_id = var.agent_id
}

output "geo" {
  value = data.anthropic_beta_agent.products.model.inference_geo
}
```

The agent may have no value here. When `inference_geo` is unset, requests fall through to the workspace's `default_inference_geo`, so in that case Sofia should label her diagram with the workspace's default region.